The package `com.anthropic.models.beta.agents` in the Java SDK contains four classes used to define a Claude Managed Agents (beta) agent's model, web tools and permission policy:

```java
import com.anthropic.models.beta.agents.BetaManagedAgentsAutoPolicy; // SDK 2.63.0+
import com.anthropic.models.beta.agents.BetaManagedAgentsModel;
import com.anthropic.models.beta.agents.BetaManagedAgentsWebFetchToolConfigParams;
import com.anthropic.models.beta.agents.BetaManagedAgentsWebSearchToolConfigParams;
```

Classes for starting a session are kept elsewhere. `SessionCreateParams`, `BetaManagedAgentsAgentParams` and `BetaManagedAgentsSessionAsyncToolsEnabledParams` all come from the sibling package `com.anthropic.models.beta.sessions`.